**Q: We've been uploading source files one by one for our Claude Managed Agents runs. Is mounting single files the only way to preload the container? Our code already lives on GitHub.**

It isn't the only way. The `resources` parameter of `client.beta.sessions.create` (Python SDK, beta namespace) is how data gets into the container before the agent starts, and individual files are one use of it. The same field can clone a GitHub repo instead.

For comparison, the file form lists IDs returned by the Files API:

```python
resources=[
    {"type": "file", "file_id": calc_file.id, "mount_path": "calc.py"},
    {"type": "file", "file_id": test_file.id, "mount_path": "test_calc.py"},
]
```

The Claude Cookbook's orchestrate notebook for Managed Agents demonstrates the repo-cloning use of `resources`.